`build-connector` is what the content-strategy skill in Anthropic's Small Business plugin tells Claude to offer when the owner wants to use a tool that isn't connected or listed. The skill calls its named connectors "the tested paths, not a wall." `build-connector` checks the connector directory first and otherwise connects through Zapier, never hand-building against a raw API. After the connection exists, the tool works in the skill like any other optional connector, under the same approval gates.